Picture an online shop that sorts every incoming email into a category, sends it to the right queue and pulls out the order number, all within a tight latency target and on a small budget. Those steps are classification, routing and extraction at high volume, and sub-agent tasks fall into the same class of work. On Claude Platform the model for this profile is Claude Haiku 5.5, the default and current Haiku, which took over from Claude Haiku 4.5.